Routine work with a long cost tail is one of two cases where a Claude orchestrator, a frontier model delegating to cheaper workers, came out ahead in Anthropic's tests. The evidence is an easy slice of BrowseComp on earlier models, and it has a limit: it covers only problems that the delegated configuration answered correctly in every run. Measure this case first on your own tasks, tracking accuracy as well as cost.